`client.beta().messages()` is the beta path of the Claude API Java SDK client, and it works with types from `com.anthropic.models.beta.messages.*`, such as `BetaMessage`. Its non-beta counterpart, `client.messages()`, works with types from `com.anthropic.models.messages.*`, such as `Message`. The `beta` segment appears in the call and in the package name together, or in neither.

```java
// client.messages()
import com.anthropic.models.messages.Message;

// client.beta().messages()
import com.anthropic.models.beta.messages.BetaMessage;
```